`resources.update` changes a mounted repo's token on a live Claude Managed Agents (beta) session. It takes the resource ID, plus the session ID and the new token. In TypeScript:

```ts
await client.beta.sessions.resources.update(resourceId, {
  session_id: session.id,
  authorization_token: newToken,
});
```

Swapping or adding repositories is a different matter. A `github_repository` resource stays attached for the session's lifetime, so working with another set of repos means creating a new session.